Marek added a single line to his organization's block list, forbidding schema changes on the production database. During review, a teammate asked whether the protections that ship with the product were still in force. As written, they might not be.

In Claude Desktop on 3P (third-party mode), the `autoModeRules` key (since version 6.28899.2) holds lists of rules for Auto mode, where Claude decides which actions need approval. A list that lacks the entry `$defaults` can replace the built-in rules. Starting the list with `$defaults` keeps them, so Marek's line adds to the set:

```json
{
  "hard_deny": ["$defaults", "Schema changes on the production database"]
}
```

The advice holds for each list separately. If Marek later writes `allow`, `soft_deny` or `environment`, each of those should begin with `$defaults` as well.